**Q: I've worked with verification pipelines before, and my usual worry is that they only gather supporting material. Am I right that the `/fact-check` command in claude-agent-sdk-demos also asks for evidence against the claim?**

Yes. The source search step of the `/fact-check` command, part of the research agent in Anthropic's anthropics/claude-agent-sdk-demos repository, explicitly tells Claude to "Look for counter-evidence." That is one of three instructions applied to each factual component of the claim. The other two are to find primary sources, which the command describes as official data and academic papers, and to find secondary sources, which it describes as reputable journalism. Source search is the second of the command's five steps, coming after the claim has been decomposed into verifiable components.